Work product that comes from agents rather than people calls for quality controls and managerial systems that have evolved to handle it. Collaboration with agents likewise means reskilling, and that applies to workers at every level of a company. These were among several changes that have to take place at the same time for agents to affect business results, according to Boston Consulting Group (BCG) in the 2026 State of AI Agents report published by Anthropic.